**I'm building SIEM filters for the Claude for M365 add-in's warning and error logs. Which fields tell me what broke and where?**

In addition to the resource attributes, a diagnostic log record sent to your custom OpenTelemetry collector can carry several fields for that. `component` names the part of the add-in that logged the record. `error_type` holds the add-in's error category, and `tool_error_type` holds the failure class for a tool. `exception.type` is the error's name, usually its class name. `error_code` comes from Office or from the failed request, when a code exists, and `http_status` gives the status of a failed HTTP request, when there is one. A given record may lack any of these, so write filters that tolerate missing fields.